**Finding Claude's tool call inside the response content**

The first item in `message.content` is not necessarily the tool call, because a Claude response may open with a text block. For that reason the April 3, 2024 Claude Cookbook calculator recipe, written with the Anthropic Python SDK, filters by type and takes the first match. From the result it can read `id`, `name` (such as `calculator`) and `input` (such as `{'expression': '1984135 * 9343116'}`). The block type to look for is `tool_use`:

```python
tool_use = next(block for block in message.content if block.type == "tool_use")
```